# FAQ: does an MCP task survive quitting Claude Code?

**What counts as an MCP task?**
It is a lengthy job, for example a build or a report export, that a Model Context Protocol server carries out itself by means of the MCP tasks extension. Claude Code supports it from v2.1.304.

**I exited without backgrounding my session. Is the job gone?**
On a remote server, no: the task keeps running after you leave. If you don't want that, stop it in `/tasks` before exiting. If you do, resume the same session later.

**Does the same hold for a stdio server?**
Exiting Claude Code stops a stdio server's process. Let the task complete, or stop it from `/tasks`, before you quit. Skip this only when the server's documentation states that its tasks continue after the server stops.

**How do I pick a task up again?**
Go back interactively to the session that has it, using `claude --resume`, `claude --continue` or `/resume`. For a session that isn't running in the background, Claude Code starts following the task again after the server connects.

**The task finished while I was away. Will Claude get the result?**
Yes, if the server still knows about the task when you return to that session.

**Can I rename or reconfigure the server in the meantime?**
Leave it alone until you have the result. Returning to a task calls for the server's name and connection settings to stay the same as before.